A log entry saying that `claude-opus-5-6` wrote a streamed answer can be wrong even though the request asked for that model. If the request was refused partway through and the Claude API retried it elsewhere in the same call, a different model finished the response. The same risk applies to a model label displayed beside the text. An app with either need should monitor the stream for the handover produced by server-side fallback, the beta feature enabled with `server-side-fallback-2026-07-01`, which arrives as a `fallback` content block.